**Q: I ask Claude for the same rundown every single morning, and the same report every Friday. Is there a way to stop retyping it?**

Yes, use scheduled tasks in Claude Cowork. You describe the recurring work one time, and Claude delivers it on the schedule you set, whether that's a morning briefing or a Friday report. A scheduled task can run in the cloud, in which case it keeps going when your computer is off. The schedule doesn't lock you in, either: if you want the report on a Wednesday afternoon, you can run the same task on demand.